**Disabled organization, but no key in sight**

Chen, a technical writer, has searched his shell profile and found no API key anywhere. Claude Code still refuses his prompts with a message of this form:

```text
API Error: 400 ... This organization has been disabled.
```

The API rejected the request because the credential that Claude Code sent belongs to a disabled organization. When the message starts with `API Error: 400`, the credentials to check are those other than `ANTHROPIC_API_KEY`. They include the saved login and a key from `apiKeyHelper`, the setting that names a command Claude Code runs to obtain a key.

Chen runs `/status` in a Claude Code session to see the credential in use, then replaces it. In his case `/status` shows a saved login from a past client engagement. For a saved login, he can sign in with a different account or contact support.